Claude Managed Agents agents that set `speed: "fast"` on Claude Opus 4.8 each needed an update once fast mode was removed for that model on November 30, 2026. To remain on Claude Opus 4.8, the update sends a `model` object with `speed` left out and with every setting worth keeping stated again. The result is a new agent version. Using that version requires the same changes that are described for when a model is retired.